**The Personal connectors tab in Claude Tag admin settings**

The **Personal connectors** tab sits under **Claude's access** at `claude.ai/admin-settings/claude-tag`. On Team and Enterprise plans, an admin uses it to manage what Claude holds for review when it works with personal connectors, which are the tools users add to their own claude.ai accounts. Holding a result for review means Claude shows it to the requesting user before anything posts to the Slack channel.